**Questions and answers: ThoughtSpot, Snowflake and Claude**

These answers follow Anthropic's account of September 23, 2026.

*What does ThoughtSpot's platform do?*
It is an agentic analytics platform that delivers decision-ready insights to business users. The insights are grounded in the company's semantic and context layer, so that trusted answers come through deterministic and verifiable queries. Francois Lopitaux, SVP Product Management at ThoughtSpot, said the Agentic Analytics platform runs on Claude.

*Where do the models run?*
ThoughtSpot powers its AI features with Snowflake's inference API, which it uses to run models like Claude directly against customers' data inside Snowflake. The data, business context, access controls and AI stay inside one ecosystem.

*How did ThoughtSpot pay for the inference API?*
It bought the API through Claude Marketplace and applied the purchase to its existing Anthropic commitment. Its product team could therefore start building with the API on budget already set aside. Lopitaux said: "We applied a commitment we’d already made, so the purchase came out of budget we’d already approved."

*What is Spotter?*
Spotter is ThoughtSpot's AI analyst. It is listed in Claude's connectors directory, and as a connector it lets users analyze their data, build and explore dashboards, and take actions without leaving Claude.

*Does ThoughtSpot plan to sell through Claude Marketplace?*
Lopitaux described this as a wish: "we’d like to sell our agentic products through the marketplace ourselves so our customers can do exactly what we just did."